**How can my script tell which tool calls got denied during an unattended `claude -p` run?**

Request streaming JSON output. When a Claude Code run uses `--permission-prompts none` together with `--output-format stream-json`, denials show up in two places. They appear in the stream as `permission_denied` system messages, and the final result message lists them in its `permission_denials` field.

```bash
claude -p "Update the dependency pins and run the tests" \
  --permission-mode auto --permission-prompts none --output-format stream-json
```

A script can watch for the `permission_denied` messages in the stream, or read `permission_denials` from the result message at the end to get the list in one place.